# Worked example: the ten most invoked skills of a quarter

An administrator of a Claude Enterprise organization wants the ten most invoked skills for January through March 2026. The Claude API's beta Get Skill Usage endpoint, `GET /v1/organizations/analytics/skills`, answers this in one call, given an API key with the `read:analytics` scope.

```http
GET /v1/organizations/analytics/skills?starting_date=2026-01-01&ending_date=2026-04-01&order_by=invocation_count&limit=10
```

**The period.** `starting_date` is an inclusive UTC date, and 2026-01-01 is the earliest allowed. Sending it in place of `date` (the two are never combined) enables rollup mode, so every skill comes back as a single row covering the whole quarter. `ending_date` is exclusive.

**The sort field.** Without `order_by`, rows are sorted by `skill_name`. The other accepted fields are `attributed_list_price`, `distinct_user_count`, `estimated_overage_spend` and `invocation_count`; anything else returns 400.

**The direction.** No `order` appears in the request because none is needed. When `order_by` names a metric, the direction defaults to `desc`, which yields a top-N ranking. For the endpoint's own sort column the default is `asc`. Adding `order=asc` to this request would list the least invoked skills first.

**The size.** `limit=10` keeps the first page to ten rows. The parameter accepts 1 to 1000 and falls back to 100. Ranks eleven onward are reached by sending the response's `next_page` value, an opaque cursor, as `page`.

**A follow-up that fails.** Asking for the same ranking within Claude Code alone, by adding `filter[]=product:claude_code`, returns 400. Neither `order_by` nor a lone `order` can accompany `group_by[]` or a filter on `product`, `rbac_group_id` or `user_id`.